**Review charges when Claude Code runs through Bedrock or Vertex AI**

An organization that uses AWS Bedrock or Google Vertex AI for other Claude Code features will still find its automated pull request review costs on its Anthropic bill. Those reviews are paid for with usage credits, leaving the included usage of the Team or Enterprise plan untouched. This separate billing applies to Code Review for Claude Code, which posts findings on GitHub pull requests.